**Q: What should I put in my prompt when I ask Claude to compare proposals? "Compare these" feels too thin.**

Claude Academy's example prompt, written for a choice among three payroll providers, is a useful pattern. It states the deadline (a decision by Friday) and the audience (a CFO who will see the result). It lists what to compare, and it says what to flag. The core reads:

```
Extract and compare base monthly costs and fees, onboarding timelines, contract lengths and terms, key feature differences, and support options. Create a comparison spreadsheet that shows everything side-by-side. Make it easy to scan—I need to present this to our CFO and we need to make a decision fast. Flag anything important I should know: hidden fees, concerning contract terms, major feature gaps.
```

Upload the proposals with the prompt, and swap in your own deadline, audience and criteria.